**Q:** Out of habit I percent-encode every string before passing it to an SDK. Should I do that for project tag filters in the Usage and Cost Analytics API?

**A:** No. The SDK and the `ant` CLI encode tag keys and values for you, so give them the raw string, such as `ops+infra`. Encoding is your job only in a URL that you write yourself. There, URL-encode any value with spaces or other special characters, such as `+` or `&`, and URL-encode a `+` or `=` in a key. A hand-written filter for the value `ops+infra` looks like this:

```
tags[claude_project][team][]=ops%2Binfra
```

Project tag reporting is a beta feature that uses the header `analytics-usage-cost-2026-08-24`.